A software vendor sells a spreadsheet assistant that each customer connects to Claude through its own preferred cloud. The vendor is tired of maintaining a per-platform table of defaults and wants one model whose reuse of earlier reasoning is supported wherever a customer deploys.

Three models qualify: Claude Opus 5.5, Claude Sonnet 5.5, and Claude Haiku 5.5. They alone have preserved thinking, the feature that determines which returned thinking blocks from earlier turns a model can use, on every listed platform. Those platforms are the Claude API, Amazon Bedrock, Amazon Bedrock (bedrock-runtime), Claude Platform on AWS, Claude Models on Google Cloud (Anthropic managed and Google managed), and Microsoft Foundry (hosted on Anthropic and hosted on Azure).

The other six supported models each miss at least one platform. Claude Sonnet 5.6, for example, isn't listed on Amazon Bedrock. The vendor should call the Messages API, the one API listed on every platform.